**How to check the outbound traffic of a self-hosted Claude Managed Agents server**

In self-hosted Claude Managed Agents you run the server, and it contacts a limited set of destination types. You can verify this from your own logs.

1. Write down the hosts for the core destinations. These are the inference provider (the service that answers model calls) and the server's database. Add the services that issue the credential for model calls, if the server obtains that credential from a service. Add a cloud provider's model-listing service, if your inference provider lists its models separately.
2. Record the hosts for MCP, OAuth and Git: the MCP servers that you allow, the Git hosts that you allow for session repositories, and the OAuth authorization servers that you list for workload authorization grants. Token endpoints belong here too, both those named by the authorization servers and those that refresh `mcp_oauth` vault credentials. The server reaches these endpoints only on hosts in `mcp.allowed_hostnames`.
3. Add whatever optional services you configured: an OpenTelemetry collector, identity providers for single sign-on, a secret manager or key management service, the services that issue the server's credential for that manager or service, and anything else that you set the server to call.
4. Open your egress proxy or firewall log and search for any host that is missing from your list.

Keep worker traffic out of this comparison. Workers are the programs that run the agent's shell and file tools, and the list above describes the server alone. A worker's reach is whatever you grant its container, VM or other sandbox, and each command that an agent runs through it shares that reach.